**Where do I paste my key in the Bedrock client? I keep looking for a spot in the Python code and can't find one.**

You don't paste one. When you call Claude in Amazon Bedrock with Anthropic's Python SDK, the `AnthropicBedrockMantle` client locates your AWS credentials by itself. That includes the short-lived credentials from an IAM Identity Center sign-in, which the AWS CLI holds after you run `aws sso login`.

Creating the client can be as simple as naming a Region:

```python
from anthropic import AnthropicBedrockMantle

client = AnthropicBedrockMantle(aws_region="us-east-1")
```

No key goes in the file, and you don't need an Anthropic API key. To see which account and role you're signed in as, run `aws sts get-caller-identity`.